**Checklist: a one-off admin task on a machine with no `ant` profiles yet**

Use this when you need Admin API organization commands from `ant`, the Claude Platform CLI, and the admin sign-in will be the machine's only profile (a profile is a named, stored sign-in).

**Before**

- [ ] The latest version of `ant` is installed. Organization commands need it.
- [ ] You hold the admin role, which the `org:admin` scope requires.
- [ ] The task isn't about organization webhooks, which have their own sign-in method.
- [ ] You've opened a shell set aside for administration, because the setup alters environment variables.

**Set up**

- [ ] Run `ant profile list`. An asterisk marks the active profile. If another profile turns up, note the active one: the sign-in makes `admin` active in your other shells too, and you'll switch back at the end.
- [ ] Run these commands in order:

```bash
unset ANTHROPIC_API_KEY
ant auth login --profile admin --admin
export ANTHROPIC_AUTH_TOKEN=$(ant auth print-credentials \
  --profile admin --access-token)
```

**Work**

- [ ] Run organization commands in this same shell. For instance, `ant organization:users list` shows the organization's members.
- [ ] At the first 401, rerun the `export` line. The exported token has a short life, and `print-credentials` fetches a replacement for an expired one.
- [ ] If that doesn't clear the 401s, sign in again with the identical `ant auth login` command, then rerun `export`.

**After**

- [ ] With no other profile to return to, run `ant auth logout --all` so that `admin` doesn't remain active. The command revokes the tokens on the server and removes every profile and credential.
- [ ] Close the shell.